**Q: I work at a contract research organization. We're all scientists, so we should qualify for Anthropic's discounted plan with Claude Science, shouldn't we?**

Your organization falls outside that offer. The discounted Claude Team plan for scientists does include access to Claude Science, but it is available to active scientists at academic and nonprofit research institutions around the world. Eligibility is verified through the group's principal investigator. Anthropic directs for-profit companies, contract research organizations and industry R&D teams to its Team and Enterprise plans instead, where Claude Science is available in beta once an admin enables it.